Golden task completion was the main metric agreed on 2026-10-08 for the support-desk example run in anthropics/single-agent-loop-kit. It uses `evals/golden.jsonl` with `evals/run_eval.py`, which at that time held 12 end-to-end tasks graded on backend actions and the reply text, not on the route. Tags give per-agent slices. The baseline was measured on `KIT_MODEL=claude-opus-5` at 12 tasks x 2 reps, and it covered tasks complete, latency per task, tokens per task, model calls per task, and how far the score moved between reps.